A graduate student watching his Claude plan's usage during thesis season assumes that a request only counts once he sends it. He has started typing a change into an artifact holding his literature table and is deciding whether to finish. For the beta that lets users ask Claude from inside an artifact, Anthropic's changelog of November 30, 2026 says otherwise: "Requests use your plan's usage limits as soon as you start typing." Usage therefore begins when he starts entering text after selecting the Claude icon in the artifact's corner, before he finishes the request. Working out the change he wants before he begins typing fits this rule. The beta was rolling out to some Pro, Max, and Ultra accounts, and these requests draw on that plan's usage limits.